An organization that registers an OpenTelemetry destination through the beta Telemetry Destinations endpoints of the Claude API has settings that apply to the traces sent to that destination. The API represents those per-destination trace settings in one object, and the name of that object type is `BetaTelemetryDestinationTraces`. The endpoints that manage these destinations sit under the path `/v1/organizations/telemetry_destinations`.